**Agents slow down with no error after an upgrade**

A live sports-commentary app relies on quick replies from an agent that uses fast mode with Claude Opus 4.8. After self-hosted Claude Managed Agents went from 0.16.0 to 0.20.0, replies took longer, yet no request failed.

Upgrades from 0.16.0 or earlier affect two groups of fast mode agents. One group uses Claude Opus 4.8. The other uses any model served through Amazon Bedrock, Microsoft Foundry, or a `bedrock-invoke` model gateway. The app's agent belongs to the first.

Such agents have to be updated to satisfy the fast mode requirements. Left unchanged, an existing agent drops to standard speed silently. Two actions are also blocked: saving such an agent with fast mode, and overriding a session's model with fast mode. Since running sessions report nothing, the team reviews its agent definitions directly.